Time travel is one of the Delta Lake features that the `sql-queries` skill, in the data plugin of Anthropic's knowledge-work-plugins repository, lists for Databricks SQL. It reads a table as of an earlier point, identified either by a timestamp with `TIMESTAMP AS OF` or by a version number with `VERSION AS OF`. A related command, `DESCRIBE HISTORY`, shows the table's history.

```sql
-- Time travel
SELECT * FROM my_table TIMESTAMP AS OF '2024-01-15'
SELECT * FROM my_table VERSION AS OF 42

-- Describe history
DESCRIBE HISTORY my_table
```